Consider a research question that leads to several web searches within one Claude API request. Every search result extends the prefix, and a later pass of the agentic loop would have to process it again unless it could be read from cache. If the developer has set `cache_control` somewhere in the request, the API caches up to each server tool result so the following iterations can reuse it. If there is no marker at all, that does not happen. The mechanism is the automatic cache breakpoint on server tool results.